A typo in an email address won't be caught by a confirmation message when a Primary Owner or Owner of a Claude Team or Enterprise organization names who members should ask about seats, access, and managed features, because no such message is sent. Reading the address carefully before saving is the recommended step when setting the internal help contact.